Escalation is the final part of the fictional card-declines triage reference in anthropics/oncall-kit. It ties page severity to a sustained decline-rate breach as defined in ONCALL.md. It also gives each fix an expected window, with sample values of about 15 minutes for failover and about 10 minutes for a rule rollback. A blown window is read as a sign that the classification is wrong, and the instruction is to "re-run first checks with the ruled-out branches back in."